A game programmer tries to use Claude Code on the studio's render machine through an SSH connection in Claude Desktop. He sees `Couldn’t set up Claude Code on <host>`, and has been messaging the IT person with "it doesn't work" and little else.

This is a remote setup failure: the SSH login succeeded, but Claude Desktop couldn't copy Claude Code to `~/.claude/remote/` or start it there. Only two bracketed codes, `[CLI_UNRESPONSIVE]` and `[LINE_NOT_RUN]`, have steps of their own. His message carries neither, so he should check the render machine against Desktop's remote machine requirements.

It becomes the administrator's turn in two cases: when the message appears again, or when it only says to try again or to ask the machine's administrator. He then sends that person the complete message, with its code, along with Claude Desktop's logs.